Marta, newly in charge of her university lab's Anthropic organization, inherited a notes file with two long identifiers and no labels. One begins with `svac_` and the other with `fdrl_`. She wants to edit the rule that lets the lab's automated jobs get tokens, and she can't tell which string belongs in the URL.

The Claude API's Update Federation Rule endpoint, `POST /v1/organizations/federation_rules/{federation_rule_id}`, takes the rule's ID as its path parameter. In its example response, the rule's `id` starts with `fdrl_`:

```json
{
  "id": "fdrl_01SDCCSbTxrXDpWc1phhtcfK"
}
```

The `svac_` prefix appears in that example on the target's `service_account_id`, so the `fdrl_` string is the one that matches a rule. Marta needs an OAuth access token with the `org:admin` scope, for instance from `ant auth login --scope org:admin`, since Admin API keys are not accepted.